`pattern` and `changed_validated` are fields of the Claude API's `anthropic-thinking-prefix-mismatch` response header, an unpublished preserved-thinking diagnosis that may change or stop without notice. `pattern` hints at the shape of the edit that broke a thinking block, using the same words as the request-diff script `prefix_diff.py`. `changed_validated` gives the first changed path in the request. The replay script `drop_block_probe.py` prints both on its "why:" line. That line may be missing in the probe's `--stream` mode, since streamed responses can miss the header.